**Q: I'm new to building on Zoom, and the documentation is huge. A coworker mentioned a Zoom plugin for Claude. What is it, and where do I find it?**

It is the Zoom plugin, a partner-built Claude plugin kept in the anthropics/knowledge-work-plugins GitHub repository under `partner-built/zoom-plugin`. Its purpose is planning, building and debugging Zoom integrations.

According to its README, the plugin helps in four ways. It helps choose the right Zoom surface, meaning the part of Zoom that an integration is built on, such as the REST API or the Meeting SDK. It helps shape the implementation, and it helps debug failures. It also routes to the right Zoom references, so a user does not have to read the whole doc tree before starting.